Pull request #839 in the `modelcontextprotocol/typescript-sdk` repository holds the prototype implementation of SEP-991, the Model Context Protocol proposal created on 2025-07-07 for OAuth Client ID Metadata Documents (HTTPS URLs used as client IDs). The prototype demonstrates four things: hosting the metadata document on the client side, fetching and validating metadata on the server side, integrating with existing MCP OAuth flows, and proper error handling with fallback behavior. It is available at https://github.com/modelcontextprotocol/typescript-sdk/pull/839.